**Q: Custom tool call came in with no `evaluated_permission`. Safe to just run it?**

No. In a Managed Agents session on Amazon Bedrock (beta), an `agent.custom_tool_use` event without `evaluated_permission` shows no decision at all, and the server may have refused the call. A missing field is not an `allow`.

Hold off until a `session.status_idle` event names the call's id in `stop_reason.event_ids`, and run the tool only then. That wait may be long, and the idle event may never list the id, in which case the tool stays unrun.

The rule differs when `evaluated_permission` is present: the client then acts on `allow`, `ask` or `deny` right away, with no wait for idle. In both cases the server can close the call first, for example at an interrupt, and you then send nothing more for that id.